A consultant is writing one script that must work against several clients' Sentry installations, some of them older and self-hosted, and she is unsure whether to identify things by name or by number. The Sentry API reference in the sentry-api skill of Anthropic's claude-tag-plugins repository sets out the rule: organizations and projects go in the URL by slug, a string such as `acme` or `backend`, while issues, events, rules and members use a numeric or hex ID.

Filtering is the subtle case. On `issues/`, `events/` and `stats_v2/`, the `project` parameter accepts either the numeric project ID or the slug per current docs. The reference recommends passing the numeric ID for robustness across older self-hosted versions. She can fetch those IDs here:

```
GET /api/0/organizations/{org}/projects/
```